Publishing the server is off the table, but Claude still has to search the internal knowledge base behind it. This is a common shape for the problem: the Model Context Protocol (MCP) server is private, it can't be given a public endpoint, and Claude needs a way to reach it. The fitting choice is an MCP tunnel, whose connections start inside your network. Note its status before planning: research preview on Claude Platform, available in Claude Enterprise.